A parallel session in Claude Code is a second (or third) full Claude Code instance that works on a separate task inside its own Git worktree, which is a separate checkout of the repository on its own branch. Every parallel session keeps a conversation and a context window that belong to it alone. Running several of them is how one engineer drives several streams of work at the same time.